**Briefing: what Beauty Salon CRM by MakeBox needs, and how far it reaches**

*Prerequisites.* Beauty Salon CRM by MakeBox, a salon plugin in the Claude marketplace, depends on a separate customer relationship management (CRM) system, because the plugin itself is not one. That system has to be connected through MakeBox, and it can be either MakeBox CRM or a GoHighLevel that the user already owns.

*Help with getting started.* A component called account-and-setup answers questions about the things the plugin needs in order to work: the MakeBox account, the plan on that account, and a CRM. It is intended for situations such as a person who has no GoHighLevel or no CRM yet, or a person who asks how to start or how to connect a location.

*Connection.* The connector included in the plugin is called Makebox Ghl. The address it connects to is mcp.makebox.ai.

*Reach beyond the salon.* The plugin's listing says that a user receives every MakeBox tool for GoHighLevel, not just the ones for salon work. It puts the count at more than 700 actions and names contacts, conversations, calendars, deals and workflows among the areas they cover.

*Where the wider tools are handled.* The more-gohighlevel-tools component reads or changes the parts of GoHighLevel that fall outside salon work, and it can show everything MakeBox is able to do there. The listing directs its use to cases where no other installed skill fits the request.